**Finding which Salesforce records changed in a time window**

Thirty days is the limit in two senses when asking Salesforce which records changed: the `start` and `end` of the window can be no more than 30 days apart, and no more than 30 days old. Both parameters are written in ISO-8601. The response is a set of IDs. For removed records the call is `GET /sobjects/{type}/deleted`, and for modified records it is `GET /sobjects/{type}/updated`, with `{type}` naming the object. The Salesforce plugin in Anthropic's claude-tag-plugins repository lists both calls in its API reference.